**`name` plus subject identifies an owner**

An issuer entry's `name`, combined with the caller's subject, is how self-hosted Claude Managed Agents records who owns a resource. The subject is the ID that `subject_claim` selects. When you move an issuer to HTTPS, keep the provider, the entry `name`, and the subjects unchanged, or callers can lose access to their own resources or take over another person's. Begin by confirming that every caller's subject is the same at the HTTPS address. If any differs, stop and follow the documentation in the new release's archive.